**Q: A product manager just wants to try prompts in the Playground. What's the smallest role I can give her in our Claude Console organization, and what do the bigger ones add?**

Give her `user`. It grants Playground access and nothing more. The Playground comes with every Claude Console organization role, and three roles each add one capability on top of it:

- `claude_code_user` adds Claude Code.
- `developer` adds managing API keys.
- `billing` adds managing billing.

If she later needs Claude Code, `claude_code_user` is the matching role; if she needs to manage API keys, it is `developer`. The fifth role, `admin`, holds all of these permissions and can also manage users. These names apply to Claude Console organizations only, since Claude Enterprise organizations have a different set of roles.